**Five mistaken beliefs about timeouts when reading Claude Managed Agents events from Python**

*"The stream never closed, so something broke."* `GET /v1/sessions/{id}/events/stream` is meant to be long-lived. It delivers Server-Sent Events in real time, and the server sends heartbeats periodically to hold the connection open.

*"`timeout=(5, 60)` caps my `requests` call at about a minute."* It does not. That setting, and `httpx.Timeout(120)` too, limits the wait between chunks, and the clock resets with every byte received. A response that trickles, whether from heartbeats, a wedged chunked-encoding body or a misbehaving proxy, can keep the call blocked indefinitely.

*"One of the libraries must have a total-time option."* Neither `requests` nor `httpx` has a built-in wall-clock timeout. A hand-written poll loop has to supply its own: record `time.monotonic()` at the loop level and break or cancel once a single request overruns its time budget. A watchdog thread works, as does `asyncio.wait_for()` wrapped around async httpx.

*"The paginated endpoint hung after headers, so I should tune my client."* When `GET /v1/sessions/{id}/events` behaves that way, the likely causes are a request sent to the `/events/stream` path by mistake or a stall on the server. Report it rather than treating it as a client-configuration issue.

*"Raw HTTP is the safer choice because I control it."* The preferred approach is the SDK. `client.beta.sessions.events.stream()` and `client.beta.sessions.events.list()` handle timeout and retry sanely.